**Making an approval rule hold where subdirectories have their own policy**

A GitHub repository can contain approval policy files in subdirectories as well as at its root. When a rule should keep applying beneath those subdirectory files, Claude Approvals provides the setting `nested: inherit`, written on the rule itself. The setting isn't absolute protection. A policy file that is a parent of the one holding the rule can get around it by using `nested: bypass`.